**Worked example: an afternoon with sessions in Claude Code 2.1.290**

A developer is using version 2.1.290 of Claude Code, Anthropic's agentic coding tool, and has a session named `billing-refactor`. She does not remember its id. In this release, part of a session name works in place of the id for two commands, so she types:

```bash
claude logs billing
claude attach billing
```

While she works, a background agent raises a permission prompt. The prompt displays the shortcut Ctrl+X Ctrl+K, which stops all background agents. Showing that shortcut in these prompts was one of the release's improvements.

She also notices a background session whose scheduled task is gone. About 20 seconds after the task disappears, the session moves to Completed. From 2.1.290 on, a session in this situation can be updated or shut down when it is idle.

Her last job is to try Managed Agents. She wants one of the Console's quickstart templates, so inside Claude Code she enters:

```
/claude-api managed-agents-onboard deep-researcher
```

With a quickstart name as its argument, the command builds that template with the `ant` CLI, a command-line tool. A colleague then sends her a link to a page that describes a different Managed Agents pattern. The same command accepts a URL, in the form `/claude-api managed-agents-onboard <url>`, and sets up the pattern that the page describes as `ant apply` files. Both forms were added in 2.1.290.